**Preparing a Claude Code cloud session before Claude starts working**

Dependencies, tool configuration, and downloads that a Claude Code cloud session lacks can be put in place ahead of Claude Code's launch. The commands are written in Bash and execute with root privileges on Ubuntu 24.04, which lets you use `apt install` as well as most language package managers. They run as a new session starts, and the cloud environment setting that holds them is called the setup script.